Saving the consumer key and consumer secret in the organization's "Salesforce (Beta)" connector does not sign anyone in to Salesforce. One step remains for each person: logging in with their personal Salesforce account, which happens on their first use of the plugin. That is how member access begins in Salesforce in Claude, the beta plugin from Salesforce that brings Salesforce data and workflows into Claude.